**Moving a hillclimb adapter from v1's `category` to v2's `tags`**

Adapters written for version 1 of the hillclimb state format grouped eval rows with one `category` value. In schema v2, which defines the `state.json` that the `report.html` renderer reads, the `tags` string array on each `Example` replaces it.

1. **Put the old category first.** The array is ordered. The report UI clusters rows by `tags[0]`, the primary grouping key, and treats later entries as secondary filters. Sorting the array alphabetically could therefore change how rows are grouped.
2. **Confirm the three required fields.** Every `Example` needs `id` and `prompt` as strings, plus `results`, which maps each variant id to an array of `RepResult` records (one per repeated run). An empty array for a variant is valid.
3. **Add optional fields where they help.** `split` accepts `"train"`, `"val"` or `"test"`. `meta` takes arbitrary sidecar data, typed `{ [k]: any }`. `tags` itself is optional too, as is `attachments`.
4. **List input files in `attachments`.** This `Attachment[]` holds input artifacts, and the transcript view shows them above the first user turn.

A row that was formerly in category `charts` becomes:

```json
{
  "id": "chart-012",
  "prompt": "Which month had the highest rainfall?",
  "split": "val",
  "tags": ["charts", "bar", "single-series"],
  "meta": { "author": "eval-team" },
  "attachments": [{ "ref": "inputs/chart-012.png" }],
  "results": { "baseline": [], "v1": [] }
}
```

In the report, this row clusters under `charts`, with `bar` and `single-series` available as filters, and the chart image is placed ahead of the user's question in the transcript.